Claude Sonnet 5.6 uses `medium` as its default effort level in the Claude API. The default is the level that applies when a request doesn't set effort itself. Its predecessor, Claude Sonnet 5.5, defaults to `high`. An application that moves from Claude Sonnet 5.5 to Claude Sonnet 5.6 and wants to remain at `high` has to set that level explicitly.